Session creation is the moment when a Claude Managed Agents (beta) session takes its dynamic workflows setting. The session copies the setting from its agent, where it lives in the `workflows` member of the `multiagent_20261001` block, and keeps that copy. Later edits to the agent through `agents.update()` don't reach sessions that already exist. An update sending `workflows: {"type": "disabled"}` therefore affects sessions created afterward, while earlier sessions continue with the value they started with.